**The `.env` file in the Eval-Driven Agent Development workshop**

The `.env` file in the Eval-Driven Agent Development workshop (anthropics/cwc-workshops) is a reference copy of the API key. The workshop's CLAUDE.md instructs Claude to write `ANTHROPIC_API_KEY` from its environment into `.env`, in case the terminal gets reopened and loses the variable. When an `.env` file already exists with a key inside, Claude must not overwrite it. The file also serves for troubleshooting: CLAUDE.md says a resource that suddenly gives a 404 probably means Claude was run in a different terminal, and Claude should then load the key from `.env`.